**Interpreting `model_context_window_exceeded`**

`model_context_window_exceeded` appears in the `stop_reason` field of a Claude Messages API response when Claude reached the model's context window limit before reaching `max_tokens`. The response remains valid, but it should be treated as truncated. Because this stop reason exists, a developer can request the maximum possible tokens without knowing the exact size of the input. Claude 4.5 and later models can return it, and earlier models need the `model-context-window-exceeded-2025-08-26` beta header.